The launch-review skill in the product-legal plugin of Anthropic's claude-for-legal repository uses the team's own review framework where there is one and an 8-category default where there is not. It calls the categories "stable framing concepts." Within each category, Claude is told to research the regulatory regimes that apply to the product's sector, audience and jurisdictions before calibrating severity. The reason given is that what blocks a launch in one jurisdiction or sector may be routine in another.